Claude for Financial Services, Anthropic's offering for banks, insurers, and other financial firms, provides actuarial review for insurance teams. It reviews actuarial workbooks and regulatory filings directly in Excel. Anthropic lists three tasks for Claude here: validating formulas, flagging anomalies, and drafting filing narratives. The insurance team retains sign-off on reserves.